Keep-alive requests, the `max_tokens: 0` calls that refresh a 5-minute prompt cache on the Claude API, can be refused by rate limits. Three Claude Fable 5.1 sessions in Anthropic's 45-minute-pause tests sent each one a single time, lost some to rate-limit refusals, and were excluded from the mean. The reported $0.71 per 5-issue session averages six further sessions, which sent any refused keep-alive request again within two seconds.